**Managed MCP configuration**

Managed MCP configuration gives organizations centralized control over which MCP (Model Context Protocol) servers their users can connect to in Claude Code. It has several parts:

- `managed-mcp.json` deploys a fixed server set.
- `managedMcpServers` provides servers to every user.
- `allowedMcpServers` and `deniedMcpServers` restrict servers.